The replacement sandbox is the one that takes over a turn after the 1-hour limit stops the original, in self-hosted Claude Managed Agents on Kubernetes or Docker Compose. It usually starts within about 2 minutes on Docker Compose and within about 6 minutes on Kubernetes, and the turn then carries on inside it. The handover is silent: your client receives no event marking the switch from one sandbox to the other.